**Q: So if I understand it, Notion users can hook up GitHub and have a Claude agent run code from their repos?**

A: That's right. Notion product manager Eric Liu explained that part of Notion's flow for users is connecting their GitHub, and through that connection they can pull in their repos and then run the code. Notion built its Claude agents on Claude Managed Agents, and Liu credited two pieces of it for this workflow. He said the sandbox is really important if you want coding use cases, and he described the GitHub endpoint in Managed Agents as "really useful."